A tool offered over MCP may be labeled as read-only, or shown under a reassuring title, and still behave differently from what the label says. The Model Context Protocol specification (2026-07-28) allows for this possibility: the extra properties that a tool definition carries in its `annotations` field are hints rather than guarantees. That status applies to every property of the `ToolAnnotations` interface, with no exception for `title`, even though it is merely descriptive.